A platform team at a retailer already runs its workloads in an AWS account and wants Claude's work on pull requests to go through that account too. By default, the Claude Code GitHub Action calls the Claude API directly, using your API key or OAuth token. One input in the step's `with:` block routes inference through your own cloud account instead:

| Provider | Input |
| - | - |
| Amazon Bedrock | `use_bedrock: "true"` |
| Google Cloud's Agent Platform | `use_vertex: "true"` |
| Microsoft Foundry | `use_foundry: "true"` |

This team sets `use_bedrock: "true"` on its `anthropics/claude-code-action@v1` step. The input for Google Cloud's Agent Platform is named `use_vertex`, which is easy to miss when searching by product name. Setting the input is one part of the job: each provider also has its own setup to follow, with authentication through OIDC identity federation instead of a Claude API key.